**Streaming output from non-interactive Claude Code**

Users running Claude Code non-interactively in print mode, which the `-p` flag selects, gained support for streamed output on April 17, 2025. Turning it on meant setting the output format to `stream-json`, written in full as `--output-format=stream-json`. Claude Code 0.2.66 was the version in which print mode first supported this option.